**Q: Input tokens keep climbing in my multi-turn Claude chat after it looks things up online, even when users type only a few words. What's going on?**

The search results are being counted. With Claude's web search tool, results count as input tokens in two situations: while Claude keeps searching within a single turn, and in later turns of the conversation.

The second case explains your numbers. To continue a Messages API conversation, you send the assistant's content blocks back unchanged, including each result's `encrypted_content`, and the API decrypts it to restore the results in Claude's context. A short follow-up message therefore still carries the earlier results as input. Stripping that field isn't a workaround: missing or modified `encrypted_content` fails with a 400 validation error.